**As someone who works in security, I'm curious: does Anthropic treat prompt injection as solved for its browser extension?**

It does not. Writing about Claude in Chrome on August 12, 2026, Anthropic called prompt injection "a moving target." Prompt injection is the attack in which malicious actors hide instructions in web content, such as a page, an email, or a document, to redirect Claude. Anthropic says that it keeps hunting for new attacks and builds what it learns into each model it releases. For people using the extension, its recommendation is to start on sites they trust, and it points to its safety guide for more best practices.